**In my tool loop for Claude on Amazon Bedrock, I save only Claude's final text, and I add tool output as an assistant message since it's sort of Claude's work. Is that right?**

Both habits need changing. Append all parts of Claude's response to the history as an assistant message on every pass, before checking the stop reason. Tool results go back to Claude as a user message. The inside of the loop looks like this in Python, where `result` is the dictionary from your chat helper and the other functions are your own helpers:

```python
add_assistant_message(messages, result["parts"])

if result["stop_reason"] != "tool_use":
    break

tool_result_parts = run_tools(result["parts"])
add_user_message(messages, tool_result_parts)
```

Because the append happens first, both tool requests and final answers end up in the history.